**`serverUrl` in `allowedPluginMcpServers` entries (Claude Desktop on 3P)**

`serverUrl` is the single child attribute of an entry in `allowedPluginMcpServers`, the managed-configuration key (since version 2.2553.0) that lists the remote MCP (Model Context Protocol) servers plugins can connect in Claude Desktop on 3P, the third-party deployment. It is a required string containing a URL pattern with `*` wildcards, and a plugin's remote server must match that pattern. Entries take this form only:

```json
{"serverUrl": "https://*.example.com/*"}
```